**I've heard that discounted AI plans usually mean your data gets used for training. Is that the catch with Claude's nonprofit pricing?**

By default, no. Anthropic does not use data from Team or Enterprise accounts to train models by default. Claude for nonprofits is offered on those same Team and Enterprise plans, so an account at nonprofit pricing falls under that default too.

Keep the words "by default" when you relay this to colleagues, since that is how the policy is stated. Anthropic's Privacy Center and Trust Center have more information.